A developer who wants Anthropic to keep a connector's OAuth client ID and secret supplies them while submitting the Claude directory listing. In the developer portal, under **How users authenticate**, the first choice is **Authentication requirement**: either **Always required** or **Required when the server asks**. The rest happens on the **OAuth sign-in** card under **Authentication methods**, which **Add OAuth sign-in** creates when it is missing. There, **OAuth client** is set to **Anthropic-held client credentials** with the **Client ID** field filled, and **Client secret** is set to **Anthropic holds a client secret** with the secret typed in. This is the `oauth_anthropic_creds` authentication type.